Whenever a reply from Claude Opus 5.5 is cut short, a family-history app sends a follow-up message saying "please continue" and hopes the biography lines up. The developer, who calls the Claude API over plain HTTP, wants a cleaner method and needs to know what to add to the request.

Resumable Messages replace the workaround. They let one assistant turn span several requests: when a response stops at `max_tokens`, at the server timeout or with `pause_turn`, the API can return a resumption token for continuing it. The feature is in beta and requires this header:

```
anthropic-beta: resumption-2026-10-08
```

The header name is `anthropic-beta`, and the value must be exactly `resumption-2026-10-08`. Alongside it, the request includes the user message and `resumption` of type `enabled`. The feature is intended for long responses, so a short biography might not get a token.